`PGHOST` is one of three places that can name the database host for a self-hosted Claude Managed Agents server. The other two are the connection string and the string's PostgreSQL service file. After an upgrade from any release, the server starts only if one of them supplies the host. Two related rules apply to each string: give a single port or exactly one port for each host, and keep the `:` character out of the username. A string with three hosts, for example, can have one port or three.